An operator who adds only `agent_identity.actor.enabled` to the settings of a self-hosted Claude Managed Agents server has already turned on agent identity, the feature that issues agent tokens, because any agent identity setting activates it. Two things are then still missing. One is a single home for the key that signs the tokens: `key_file`, `key_secret`, or `kms_key`, and never more than one of them. The other is the `https://` URL that the tokens carry as `iss`, which goes in `agent_identity.issuer` (`CMA_AGENT_IDENTITY__ISSUER`).